Spotting a refusal among Claude API responses in Ruby is a Symbol comparison. The stop reason on the returned message equals `:refusal`, written with a leading colon. Code that goes on to read the structured refusal data adds a second guard, so that the fields are accessed only when the details object is present. In the Anthropic Ruby SDK, the two attributes involved are `stop_reason` and `stop_details`.

```ruby
def report_refusal(message)
  if message.stop_reason == :refusal && message.stop_details
    puts "Refused: #{message.stop_details.explanation}"
  end
end
```